**Why Claude Code offers to update a pinned model on Google Cloud**

A prompt to move a pinned model to a newer version can appear as Claude Code launches on Google Cloud's Agent Platform, the service previously named Vertex AI. It shows up when the pin names an older version and the project is able to invoke the newer one, unless the pin is an exempt kind such as one in the managed settings `env` block. Saying yes saves the newer model ID into the user settings file and restarts Claude Code. The prompt comes from the startup model checks.